On her first day with a bike-share support bot, a developer types commands the way she would say them aloud, verb first, and can't work out how to reach the events inside a session.

The `ant` CLI, Claude Platform's command-line tool, names the thing first and the operation second. When one resource sits inside another, colons join the names:

```text
ant <resource>[:<subresource>] <action> [flags]
```

Listing models is therefore `ant models list`. A session's events are a nested resource, and sessions are in beta, so the command also carries the `beta:` prefix:

```bash
ant beta:sessions:events list --session-id session_01...
```

She doesn't have to guess at names. Running `ant --help` prints every resource, and adding `--help` to the end of any subcommand shows the flags that subcommand accepts.